**`read_doc_contents` and `edit_document` in the MCP course example**

`read_doc_contents` and `edit_document` are the tools offered by the example Model Context Protocol (MCP) server in the Claude Academy course "Building with the Claude API". `read_doc_contents` is the document reading tool. In the course's example, asking "What is the contents of the report.pdf document?" triggers Claude to use it, and the application executes it through the MCP client, the component that communicates with the server.